**How to Confirm a Versioned Claude Model ID with curl**

When a colleague names a Claude model by version number, write down the matching ID and then inspect it through the Models API, which returns live details for a model.

**Step 1: find the ID.** These versioned names each have their own ID:

- Claude Opus 4.6, 4.7 and 4.8: `claude-opus-4-6`, `claude-opus-4-7`, `claude-opus-4-8`
- Claude Sonnet 4.6: `claude-sonnet-4-6`
- Claude Haiku 4.5: `claude-haiku-4-5`
- Opus 5, 5.5 and 5.6: `claude-opus-5`, `claude-opus-5-5`, `claude-opus-5-6`
- Sonnet 5, 5.5 and 5.6: `claude-sonnet-5`, `claude-sonnet-5-5`, `claude-sonnet-5-6`

Treat "opus 5" and "sonnet 5" literally. They identify `claude-opus-5` and `claude-sonnet-5`, and they are not shorthand for the 5.6 releases.

**Step 2: screen out versions that are ending.** Claude Opus 4 (4.0) and Claude Opus 4.1 are retired, and Claude Opus 4.5 (`claude-opus-4-5`) is deprecated and retires on 2027-01-22. Suggest `claude-opus-5-6` for all three. Claude Sonnet 4.5 is retired on Anthropic-operated platforms, where the suggested move is `claude-sonnet-5-6`. These statuses hold for the Claude API, Claude Platform on AWS, Claude Models on Google Cloud (Anthropic managed) and Microsoft Foundry. Amazon Bedrock and Claude Models on Google Cloud (Google managed) keep their own schedules.

**Step 3: query the model.** This request looks up Claude Opus 4.8:

```bash
curl https://api.anthropic.com/v1/models/claude-opus-4-8 \
  -H "x-api-key: $ANTHROPIC_API_KEY" \
  -H "anthropic-version: 2026-10-21"
```

The response gives `display_name` as "Claude Opus 4.8", which you can compare with the name your colleague used. It also reports `max_input_tokens` of 1000000 and `max_tokens` of 128000.